# How to verify an MCP App from the command line

An MCP App is interactive UI that an MCP server renders inside a Claude conversation. A host that supports MCP Apps finds the UI in the `_meta` of a tool in `tools/list` and loads the HTML with `resources/read`. Both are ordinary requests, so `curl` can test them on your own machine before any host is involved. These steps use Claude's JavaScript quickstart server, a `server.mjs` file in the `mcp-quickstart` folder whose `roll_dice` tool has been given a UI at `ui://quickstart/dice`.

**1. Restart the server.** In the terminal where it runs, press `Ctrl+C`, then start it again from `mcp-quickstart` so that it picks up your edits:

```bash
node server.mjs
```

Wait for the line `quickstart-server listening on http://localhost:3000/mcp`.

**2. List the tools.** From a second terminal, send:

```bash
curl -sS -X POST http://localhost:3000/mcp \
  -H 'Content-Type: application/json' \
  -H 'Accept: application/json, text/event-stream' \
  -d '{"jsonrpc":"2.0","id":2,"method":"tools/list","params":{}}'
```

The `roll_dice` entry should finish with a `_meta` object that names `ui://quickstart/dice`.

**3. Read the UI resource.** Request it by its `ui://` URI, exactly as a host would, with the same two headers:

```bash
curl -sS -X POST http://localhost:3000/mcp \
  -H 'Content-Type: application/json' \
  -H 'Accept: application/json, text/event-stream' \
  -d '{"jsonrpc":"2.0","id":4,"method":"resources/read","params":{"uri":"ui://quickstart/dice"}}'
```

**4. Inspect the reply.** Look inside `contents` for three fields: `uri` set to `ui://quickstart/dice`, `mimeType` set to the MCP App type `text/html;profile=mcp-app`, and `text` holding your HTML, beginning with `<!DOCTYPE html>`.

When steps 2 and 4 both match, the server advertises its UI the way an MCP Apps host expects. These checks show the raw responses only. Seeing the dice drawn on screen takes a host that supports MCP Apps.